The Platform Zero Data Retention terms play one of three roles when a Claude Platform vendor's customers (end customers) apply to Anthropic for zero data retention (ZDR). The ZDR itself comes from the vendor's Legacy ZDR arrangement. The terms carry it over to the Covered Models that they cover. Anthropic's approval then determines which end customers are allowed to use ZDR on those models.